**Tasks that take place inside webpages**

When the work that an agent must do happens within a webpage, Claude Platform has a tool for that case alongside computer use. It is called the browser use tool, and Claude Sonnet 5 is a model that supports it. A developer who is planning a web-based agent on Claude Sonnet 5 refers to this tool by the identifier `browser_toolset_20260801`.